**Keeping a read-only reviewer from recruiting help**

Olu set up a reviewer in Claude Code that should only read code and comment on it. One afternoon he sees that it has launched other workers, and he wants it to do the review alone.

His reviewer is a custom subagent, an assistant with its own prompt and tool access, and by default a subagent can spawn subagents of its own through the `Agent` tool. Claude Code offers two ways to take that ability from one specific subagent. Olu can leave `Agent` out of the reviewer's `tools` list, or he can add `Agent` to its `disallowedTools`. Either edit keeps the reviewer from spawning other subagents with the Agent tool. Because the change lives in that one definition, he doesn't have to lower the nesting limit that his other subagents work under.